A company in Georgia that wants to reach its financial systems through Claude, using ordinary language, can find a plugin for that purpose in the Claude marketplace. The systems involved include RS.GE for waybills and invoices, Balance.ge or 1C (OneSoft) for accounting, and accounts at three banks. The plugin that makes this connection is called Waybill.ge.